**401 during MCP tunnel setup**

A 401 that follows `registering certificate` in the setup log of a Claude Enterprise MCP tunnel has two possible causes. First check whether a forward proxy removes the `anthropic-beta` header. If it does, make the proxy pass the header and run setup again. Otherwise the setup token is no longer valid or is another credential, such as a connect token or a Developer API key, and you run setup with a new token.